**My client replies only once the session goes idle. Any cases where that's wrong?**

*The handler has worked for simple Claude Managed Agents (beta) sessions. We're about to add async tools and let the agent start workflow runs over hundreds of records.*

Both additions change the trigger. With async tools, answer each call at its own event, not from an idle event. With dynamic workflows, a run's threads cross-post their tool calls to the primary thread, and you answer those as each event arrives, without waiting for a `requires_action` idle.

Move the reply logic into the part of your stream loop that handles tool-use events. Approvals go out as `user.tool_confirmation` with `tool_use_id`, and custom tool output as `user.custom_tool_result` with `custom_tool_use_id`. The server routes by those IDs, so `session_thread_id` isn't sent back.